**Release checklist: shipping a Claude tool-use client to a new platform or model**

Go through these items whenever the platform, endpoint or Claude model behind your client changes.

**1. Does a tool definition set `eager_input_streaming: true`?** This field streams a tool's input fragments as they are generated, where the default is to buffer and validate each parameter first.

- [ ] The target is a platform that offers the field for all models: the Claude API, Claude Platform on AWS, Claude Models on Google Cloud (Anthropic managed), Amazon Bedrock, Vertex AI or Microsoft Foundry.
- [ ] Older Amazon Bedrock deployments (Opus 4.5 / 4.6, Sonnet 4.0 / 4.5, Haiku 4.5) have been tested. They have returned a 400 on the field; remove it there if that happens.
- [ ] Any custom `base_url` has been examined. A proxy or gateway may refuse the field, so omit it until someone confirms that the upstream is the real API.
- [ ] The parsed input is validated against the tool's schema before the tool runs.

**2. Does any request force tool use?** Search for these two `tool_choice` values:

```json
{"type": "any"}
{"type": "tool", "name": "get_weather"}
```

The first obliges Claude to use at least one tool, and the second obliges it to use the named one.

- [ ] The model is none of Claude Fable 5.2, Claude Mythos 5.2, Claude Fable 5.1, Claude Mythos 5.1, Claude Opus 5.6, Claude Opus 5.5, Claude Sonnet 5.6 or Claude Sonnet 5.5. Each of these answers with a 400 and the message `tool_choice: type "tool" and "any" are not supported for this model.`
- [ ] The search included token-counting and batch code, since `count_tokens` and Batches apply the same rejection.